Link, Stripe's digital wallet, has to be connected before Claude Duet can pay with it. The connection is made inside Claude Duet in three selections: first the Plugins icon, then Payments, then Link. Paying with Link in Claude Duet was announced as a beta feature on October 21, 2026, and it applies to purchases that the user approves.